**Our Claude Tag channel needs a compiler that isn't among the pre-installed tools. How do we get it in there?**

Have an Owner create a shared cloud environment whose setup script installs the toolchain. Claude Tag is one of the places a Claude Code cloud session can start from, and each cloud session runs in a cloud environment. A setup script is part of an environment's configuration and runs before Claude starts working.

Shared environments are available on Team and Enterprise plans, and an Owner creates them on the **Cloud environments** page in admin settings. After that, the channel has to be pointed at the new environment, either by making it the organization's default environment or by pinning it to the channel in the Claude Tag admin settings.